**First time asking Claude for schema-shaped JSON. I have the schema as a dict and I'm calling `client.beta.messages.create()` in Python with `anthropic` 1.x. Which parameter takes it?**

Put it in `output_config`, under the `format` key. With a Pydantic model named `Order` supplying the schema:

```python
client.beta.messages.create(
    ...,
    output_config={"format": {"type": "json_schema", "schema": Order.model_json_schema()}},
)
```

Older examples pass the inner dict directly as `output_format={"type": "json_schema", ...}`. That was the 0.x form, and `beta.messages.create()` has no `output_format` parameter in 1.x. If your call already passes an `output_config`, for example to set `effort`, merge the `format` key into that dict. When the schema comes from a model class, `client.beta.messages.parse(..., output_format=Order)` is usually the better call.